If steel takes four weeks to arrive, a three-week delivery cannot happen, whatever the machines are doing. That example supports the claim that material lead time frequently dominates a delivery date. Both the claim and the example come from the `quote-build` skill of Anthropic's Claude for Manufacturing plugin, which has Claude check material lead time when it tests a requested date.